**Porting a Python script for Claude Enterprise spend limits to plain cURL. The Python never set any headers. Which ones do I add?**

Two headers go on each cURL request to the Spend Limits API. The first is `x-api-key`, whose value is your Enterprise Admin API key. The second is `anthropic-version`, which names the API version. You never saw the version header in the Python code because the SDK sends `anthropic-version` for you, and the `ant` CLI does the same. With raw HTTP, supplying it becomes your job. Check the key's scopes as well: `GET` calls need `read:spend_limits`, while `POST` and `DELETE` calls need `write:spend_limits`. These endpoints work only for Claude Enterprise organizations.